**We have dozens of long-running sessions. If I migrate the agent's multiagent type mid-day, will they change behavior underneath us?**

They won't. Updating a Claude Managed Agents (beta) agent so that its `multiagent` block uses the `multiagent_20261001` type leaves existing sessions untouched. That cuts both ways for your rollout. Work in progress isn't altered by the migration, but those sessions also don't gain what the new block allows, such as starting workflow runs or defining subagents inline. The new configuration reaches only sessions you create after the update, so test it by starting a fresh session with the agent. Deployments on Amazon Bedrock can't make this move, because the block there takes only the `coordinator` type.